A 400 response is what the claude-cookbooks research-agent server from Anthropic returns for a malformed session identifier, such as one that begins with a hyphen or runs past 64 characters. A valid identifier has an alphanumeric first character followed by at most 63 letters, digits, underscores or hyphens. The interface contract in `claude_agent_sdk/hosting/` states this rule as a regex that `session_id` must match: `^[A-Za-z0-9][A-Za-z0-9_-]{0,63}$`.